**Q: I use `.with_raw_response` with the async Anthropic client and read `.text` off the result. What do I change for `anthropic` 1.x?**

Two things change in the `anthropic` Python SDK 1.x. On raw responses everywhere, sync or async, `.text` becomes the method `.text()` and `.content` becomes `.read()`. On async raw responses, `parse()`, `json()`, `text()` and `read()` also need `await`.

With `response` holding an async `.with_raw_response` result:

```python
# 0.x
body = response.text
data = response.content

# 1.x, async
body = await response.text()
data = await response.read()
parsed = await response.parse()
```

Sync code makes the same method calls without `await`. Any type annotations that name `LegacyAPIResponse` must be replaced as well. A type checker such as `pyright` or `mypy` flags nearly all missed call sites once 1.x is installed.